**Image Upscaler: what the plugin does and what it contains**

Image Upscaler is a plugin listed in the Claude marketplace at https://claude.com/marketplace/plugins/image-upscaler. Upscaling means producing a larger, higher-resolution version of an existing picture. The plugin's listing describes three operations on an image: it enlarges it, enhances it and sharpens it.

The starting image comes from the user's MegaScenes library. Two scale factors are offered, 2x and 4x, and three destinations are named for the enlarged result: print, wallpapers and 4K screens.

On speed, the claim comes from the marketplace listing itself, which says: "The larger file is generated in seconds."

Under the heading "What's included", the listing names two components. The first is Megascenes Upscale, which connects to megascenes.com. The second is called image-upscaler, written in lowercase with a hyphen. The names are close enough to confuse, so it helps to keep them apart: Image Upscaler is the plugin as a whole, image-upscaler is one of its two parts, and Megascenes Upscale is the other part, the one that makes the connection to the megascenes.com site. The listing page also carries an "Add to Claude" link.